Suppose a car-rental company has Claude close out returned vehicles in a desktop fleet program, and one day an error dialog reappears after every click. What stops the automation from calling the API again and again?

The answer lies in the agent loop, the program that passes actions and results between Claude and the desktop in a computer use (`computer_toolset_20260801`) integration on the Claude API. It has two ways out:

- **Task completion.** Claude responds without requesting any tool, so nothing is left to run.
- **Iteration limit.** The loop has reached its maximum number of rounds.

The second exit covers the stubborn dialog. A loop that never ends could run up unexpected API costs, and the cap prevents that. Anthropic's simplified Python loop sets it through a parameter, `max_iterations: int = 10`, and enforces it with this line:

```python
for _ in range(max_iterations):
```